**We were hoping to log MCP tool calls at our inspecting proxy. Will that work with an MCP tunnel?**

No. A forward proxy that inspects TLS still can't read the MCP requests or responses of a Claude Enterprise MCP tunnel. Inside the connection that it inspects, those messages travel in a second TLS session that runs between Anthropic and `mcp-proxy`, the tunnel stack's own proxy.

Inspection does expose credentials, though. An intercepting proxy can read any setup token, and one that inspects all connections can also read the connect token and your tunnel hostnames.